**Q: Someone told me Claude in Slack has a quicker mode. Can we switch it on for Slack only and leave Claude Code alone?**

The quicker mode is called fast mode. In Claude Tag, which is Claude working in Slack, it gives a thread faster output at a higher cost per token.

You can't allow it for Slack separately. Claude in Slack and Claude Code share one fast mode setting, so turning it on allows fast mode in both products. On the Team and Enterprise plans the setting is off by default, so neither product has it until an Owner turns it on. Before you ask for it, make sure your organization is comfortable allowing it for Claude Code too.